**Will one slow customer block everyone's refresh?**

*I see a `threading.Lock` in the Linked billing token refresh sample. Does my thread pool end up refreshing customers one at a time?*

No, because each connection ID gets its own lock. Anthropic's Python sample for Claude Platform OAuth (beta) creates them on demand:

```python
import threading
from collections import defaultdict

connection_locks: defaultdict[str, threading.Lock] = defaultdict(threading.Lock)

with connection_locks[connection_id]:
    tokens = load_tokens(connection_id)
    ...  # refresh, then save the new tokens
```

Only threads working on the same customer wait for each other. The lock is taken before the stored tokens are loaded and is held until the new ones are saved.

It has a limit: it works inside one process only. If you run several replicas, supply a lock that all of them share.